Every time Wen runs a long database migration from Claude Code in VS Code, the job reaches its "confirm the target schema" step and then gets cancelled.

The migration runs as an MCP task, a job that a Model Context Protocol (MCP) server carries out itself, and it is asking for input. In VS Code and local desktop app sessions, Claude Code asks the server to cancel such a task if you decline the question or if no form or prompt opens. Setting an `Elicitation` hook that accepts the request avoids this. The rule doesn't cover a claude.ai connector's task in the desktop app, which is answered on a card.

Wen should run question-asking tasks from a terminal session. VS Code can open a form on Claude Code v2.1.346 or later, and the desktop app can open a prompt if the task asks while Claude is still replying.